`sha-exempt` is an input of the `validate-plugins` action in anthropics/claude-plugins-community, empty by default. It names the plugins that are allowed to omit `source.sha`, the SHA pin that invariant I5 otherwise requires. The exemption covers only a missing value: malformed SHAs still fail. The list should be paired with the same list on the `bump-plugin-shas` action, which lives in the same repository.